**The tag-on-failure subscription prompt in Claude Tag**

A Claude Tag subscription prompt can separate posting from notifying:

```text
@Claude subscribe to PR #519 in acme/data-pipeline, the schema migration. When CI finishes or a review arrives, post here, and tag me if anything failed.
```

This message asks Claude to post in the Slack thread on CI completion or a new review of the GitHub pull request, but to tag the requester only on failure. Passing runs therefore appear in the thread without notifying that person.